**What `onlisttools` returns**

`app.onlisttools` is the MCP Apps SDK handler that supplies the definitions of a view's app tools, the tools Claude can call to change an open MCP App. It returns an object holding a `tools` array. The definition below has a `name`, `title`, `description` and a hand-written JSON Schema `inputSchema`. The handler works alongside `app.oncalltool`, which runs the calls. In TypeScript:

```ts
app.onlisttools = async () => ({
  tools: [
    {
      name: "add_item",
      title: "Add item",
      description: "Add an item to the shopping list that is open in this view.",
      inputSchema: {
        type: "object",
        properties: { name: { type: "string", description: "The item to add" } },
        required: ["name"]
      }
    }
  ]
});
```